"Why this works (1)", "Why this works (2)" and Next Steps close the social studies teacher plan in Anthropic's `k12-lesson-differentiation` skill. Each "Why this works" section presents one specific tier design choice with its reasoning. Next Steps then routes students by exit ticket result: "Got it" connects to a forward standard or upcoming lesson, "Almost there" gets a targeted small-group or conferring move addressing a specific gap, and "Needs re-teaching" gets a specific reteach strategy or a Tier 2/3 flag if the gap is persistent.